The answer to a `wait` call on the Messages API is a `tool_result` block whose `tool_use_id` is the ID of the wait call and whose content is brief, for example "A result arrived." It doesn't hold the slow tool's outcome. With async tools (Claude Opus 4.8 and newer models), the outcome has a `tool_result` block of its own, under the `tool_use_id` of the slow call. The application does the waiting and leaves `wait` unanswered in the meantime.

```json
{ "type": "tool_result", "tool_use_id": "toolu_02", "content": "A result arrived." }
```